Suppose an agent using thinking with tools on the Claude Messages API rewrites the text of a thinking block, or reconstructs the block itself, while assembling the history for its next request. That request, carrying the tool results, fails. The API does not accept edited or rebuilt thinking blocks in a tool loop and answers with a 400 error. The fix is to put the whole unmodified response content into `messages` as the assistant message, ahead of the tool results.